A Rollup Breakdown report (`ROLLUP_BREAKDOWN`) from TRES Finance relates original transactions to their rollup parents. The tres-report-analyzer playbook of the TRES Finance plugin for Claude Code gives Claude four tasks on the raw_data tab: count original transactions vs. rollup parents, verify that the individual transaction amounts sum to the rollup total, state the date range of the underlying transactions, and identify the largest rollup group, which is the one with the most individual transactions behind one rollup.